From $0.729 USD down to $0.075 USD: that range covers four ways of running one 45-request cached conversation of filler text on Claude Haiku 5.5 through the Messages API, as priced by Anthropic at list rates. Never summarizing the conversation gave the top figure. Summarizing at 150,000 tokens, the default, brought it to $0.272 USD. At 90,000 tokens the session cost $0.082 USD, and at 50,000 tokens it reached the bottom figure. The variable was the trigger for compaction at a token threshold.